`manifest_version`, a field of a plugin version in the Claude Plugins API (Claude Enterprise organizations only), is the manifest's `version` normalized for display. One leading `v` or `V` is dropped. The result is returned only if it is 1 to 64 characters long, starts with a digit, and uses only ASCII letters, digits, `.`, `+` and `-`. Any other result yields `null`.

```
"v1.4.0"  ->  "1.4.0"
"latest"  ->  null
```